"The Vulnerability Detection Agent," recipe 06 of the Claude Agent SDK cookbook in anthropics/claude-cookbooks, builds a vulnerability-discovery agent. The agent threat-models a C target, hunts for memory-safety bugs, and triages its findings into a report a reviewer can act on. Its find loop uses the built-in `Read`, `Grep` and `Glob` tools instead of hand-rolled file access. The notebook is `06_The_vulnerability_detection_agent.ipynb`, and the companion code is in `vulnerability_detection_agent/`.